A trademark prosecutor sees his research tool listed in a settings file but isn't sure it really works. He wants a status report he can trust. The cold-start-interview skill of the ip-legal plugin, in Anthropic's anthropics/claude-for-legal repository, sets strict rules for probing integrations, for example when he runs:

```
/ip-legal:cold-start-interview --check-integrations
```

Claude is told to report ✓ only if an MCP tool call, an actual call through the connector, succeeded. A connector that is configured but untested gets ⚪, along with a one-line how-to for confirming it. The skill forbids reporting ✓ based on `.mcp.json` declarations alone, because that "misleads users into thinking something is wired up when it isn't." If his research tool is only declared and hasn't been tested, it should show ⚪ with that one-line how-to.